**Review comments on a firewall request for Claude Desktop and Claude for Government**

An agency with a custom Claude for Government host from Anthropic submitted this draft change request:

```text
1. Allow the IP addresses of the Claude for Government host, port 443
2. Source: the Claude Desktop app only
3. Destination: our custom host only
```

**Line 1: keep the port, change the match.** Port 443 is right, because connections to the Claude for Government host and to its sign-in service use HTTPS on that port. The IP rule has to go. Claude for Government publishes no IP addresses for its host or for its sign-in service, so both belong on the allowlist by hostname.

**Line 2: the app is only half of the traffic.** Claude Desktop on every device does need the Claude for Government host, which delivers the app's configuration and carries model inference. Sign-in, however, takes place in each user's default browser and not in the app. Add a rule that lets the browser on every device reach the Claude for Government host, the sign-in service and the agency's identity provider. The sign-in service lives on a separate host, and the Anthropic representative supplies its name.

**Line 3: the custom host is not sufficient.** An agency that received a custom host from Anthropic must also let both the app and the browser reach the standard Claude for Government host. The Anthropic representative can name that host too.

Suggested revision, with the first two hosts allowed by hostname over HTTPS on port 443:

```text
App and browser -> Claude for Government host (custom and standard)
Browser         -> Claude for Government sign-in service
Browser         -> agency identity provider
```